# Handoff note: the agent sync pipeline is yours now

You are inheriting the CI job that keeps our Claude Managed Agents resources in step with the repository. It uses `ant apply` from Anthropic's `ant` CLI, and there are two commands to know:

```sh
# on pull requests: print the plan, change nothing
ant apply --dry-run agents environments

# only on push to the default branch
ant apply --yes agents environments
# afterwards, commit claude-lock.json
```

Both run from the directory that holds `claude-lock.json`, the file that maps our resource files to their IDs. For us that is the repo root. The arguments are the resource directories this project has. Please don't shorten them to `.`, which would also apply look-alike files elsewhere in the repo.

The `--yes` matters because a shell with no terminal cannot answer a prompt: without the flag, `ant apply` prints its plan and exits with nothing applied. The flag is the owner's approval of a plan they have seen in dry-run form. On the default branch the merge is that approval, which is why pull request jobs never carry it.

One failure deserves advance warning: a refused deployment that nobody edited. Check `ant --version` first.

- **Older than 2.18.0:** some of those versions mistake the `async_tools` field in the deployment's response for an edit. Update to 2.18.0 or later.
- **2.18.0 or later:** the deployment was paused or unpaused since its last apply. The server can be the one that paused it, after a failed run. This apply needs `--force`.

Each use of `--force` comes after the resources' owner has checked that nobody made other changes to them and has said to go ahead. The check is repeated every time, so the flag stays out of the standing commands above.